**Claude Academy completion badge: how it is earned**

The completion badge in Claude Academy, Anthropic's site for courses on AI and Claude, is awarded for passing a course's quizzes. That means every lesson quiz, and also the final assessment if the course includes one. Finishing the lessons alone does not earn it. As soon as the last required quiz is passed, Academy issues the badge immediately. The course page shows any quiz that hasn't been passed yet.